# Troubleshooting: Claude Desktop on 3P opens in the wrong mode

Claude Desktop on 3P runs in third-party mode, which an administrator normally activates with the managed-configuration key `inferenceProvider`. These entries cover startups that do not match what the administrator intended.

**`inferenceProvider` is set correctly, yet one user is not in third-party mode.**
Ask whether that user picked Claude.ai sign-in at the login screen, because the app honors that choice even with a provider configured. To remove it, set `disableDeploymentModeChooser`, or set `deploymentMode` to `3p`.

**The app opens in standard mode although a provider was written to the local configuration file or to Windows policy under `HKCU`.**
Check the spelling. From those two places a misspelt provider reads as unset, and with the key unset the app uses standard mode unless another key requests third-party mode.

**Third-party mode opens and shows a configuration error.**
Inspect the provider value in the machine-wide MDM profile. A misspelling there still asks for third-party mode, which then reports the error.

**No provider is set, but the app is in third-party mode.**
Another key is asking for it, and `bootstrapUrl` is one that does. It belongs to the Source category, which holds the settings for a bootstrap server, a server that returns configuration to the app:

| Key | Name in the app |
| - | - |
| `bootstrapEnabled` | Use bootstrap config |
| `bootstrapUrl` | Bootstrap config URL |
| `bootstrapOidc` | Bootstrap OIDC parameters |
| `bootstrapHeaders` | Bootstrap request headers |
| `bootstrapHeadersHelper` | Bootstrap headers helper script |
| `trustBootstrapDelivery` | Trust bootstrap-delivered settings |

None of these six keys is marked as working with the Admin Console, so look for them elsewhere in the deployment's configuration.